Tomasz runs IT for a small accounting firm. He has been asked to set up Anthropic's finance plugin, and when he looks through its configuration he sees a fixed list of connections. One tool the firm relies on isn't among them, and he needs to know whether the list is a hard limit.

The list is not a limit. In the finance plugin of Anthropic's `knowledge-work-plugins` GitHub repository, the `.mcp.json` file pre-configures specific MCP servers, the servers that link the plugin to outside tools. Any MCP server in the same category also works. The reason is that plugins describe their workflows by category, such as data warehouse or chat, and not by product. Tomasz should work out which category the firm's tool belongs to and whether an MCP server exists for it. If one does, it can serve that category.